**How to clear an `EACCES` error on a Claude Code plugin path**

`EACCES` is the operating system code for denied permission. It can appear in two Claude Code plugin errors covered here, and the steps differ slightly.

**1. Identify the error.** A `path couldn't be checked` error names the path and puts the code in parentheses. In `/plugin` the format is `skills path couldn't be checked: /home/user/my-plugin/skills (ELOOP)`, and in `claude plugin list` it is `Path not found: /home/user/my-plugin/skills (skills, ELOOP)`. Those samples show `ELOOP`, the code for a looping symlink, where yours shows `EACCES`. The other error is `Plugin not loaded: its manifest ... was not read`, with a reason that ends in `EACCES`.

**2. Note what is missing.** An unchecked path means Claude Code asked whether the path exists and received an error other than "not found", so it skipped what the path names. If the path is `skills/`, `monitors/monitors.json`, a root-level `SKILL.md` or another default component location, the remaining components are loaded. If it is the plugin's own directory, none of the plugin is loaded.

**3. Restore permission.** For an unchecked path, restore your execute permission on the directories above it. For the manifest at `.claude-plugin/plugin.json`, restore it on every directory leading to the file. Start with the directories above the manifest, then follow each symlink you reach and check the directories leading to where that link points.

**4. Reload.** Once the unchecked path is fixed, run `/reload-plugins` to load the plugin or component. Restarting Claude Code works too.